Which of two models writes better greeting-card verses? A stationery shop's developer, building on the Claude API, has no answer key, so she runs model A on 200 prompts, saves its verses as the expected answers, and scores both models by how closely they match.

That design cannot settle the question. In an eval comparing A with B, model A's outputs must never be the gold answers, meaning the references that count as correct. Reference-match scoring, which grades output by similarity to a reference, rewards imitating the model that wrote the references rather than being right. Model B loses points for differing from A, whether or not its verse is good.

She should drop similarity to A's text as the measure. A rubric or a pairwise judge, which compares two outputs directly, is the preferred way to score when the only references are model-written.